**What JSON shape goes with risk-scored Claude moderation, and which keys are optional?**

Only `explanation` is optional. The risk-level prompt in Anthropic's Python example requests only a JSON object, with no markdown or code fences, in this format (braces doubled for the f-string):

```text
{{
  "risk_level": <Numerical field denoting the risk level>,
  "categories": [Comma-separated list of violated categories],
  "explanation": <Optional. Only include if risk level is greater than 0>
}}
```

Levels run from 0 (no risk) to 3 (high risk). After parsing Claude's reply into the dictionary `assessment`, the code reads it like this:

```python
risk_level = assessment["risk_level"]
violated_categories = assessment["categories"]
explanation = assessment.get("explanation")
```

The first two keys are indexed directly. The third uses `.get()`, which yields `None` when the explanation is absent, as the prompt intends for level 0.